Is the jump in token counts a peculiarity of Claude Haiku 5.5? No. A developer who takes text measured on Claude Haiku 4.5 and sends it to Claude 4.7 or any later model sees the same kind of rise, about 30 percent, with the exact size depending on the content. What these models have in common with Claude Haiku 5.5 is the newer tokenizer, the part that divides text into tokens, and higher counts come with it on all of them.